# Design Note: Shell Helpers for Files and Sessions in Claude Managed Agents

Our Bash library wraps raw HTTP calls to Claude Platform. The first draft passed one header array to every function. We replaced it with three building blocks, because the `/v1/files` calls and the `/v1/sessions` calls carry different headers.

```bash
BASE=(-H "x-api-key: $ANTHROPIC_API_KEY" -H "anthropic-version: 2026-10-21")
BETA=(-H "anthropic-beta: managed-agents-2026-04-01")
JSON=(-H "Content-Type: application/json")

upload()        { curl -X POST https://api.anthropic.com/v1/files "${BASE[@]}" -F "file=@$1"; }
download()      { curl "https://api.anthropic.com/v1/files/$1/content" "${BASE[@]}" -o "$2"; }
list_outputs()  { curl "https://api.anthropic.com/v1/files?scope_id=$1" "${BASE[@]}" "${BETA[@]}"; }
get_session()   { curl "https://api.anthropic.com/v1/sessions/$1" "${JSON[@]}" "${BASE[@]}" "${BETA[@]}"; }
list_sessions() { curl https://api.anthropic.com/v1/sessions "${JSON[@]}" "${BASE[@]}" "${BETA[@]}"; }
```

**`upload`** posts a form with `-F "file=@path/to/file.txt"`. It gets only the key and the version, so it has neither the JSON content type nor `anthropic-beta`.

**`download`** takes a file ID, requests that file's `/content` path and saves the bytes with `-o`, for instance to `downloaded_file.txt`. It uses the same two headers as the upload and no beta header.

**`list_outputs`** is the one files call that adds `anthropic-beta: managed-agents-2026-04-01`. Its argument is a session ID, passed as `scope_id`. It lists the files that the agent wrote to `/mnt/session/outputs/` during that session.

**`get_session`** and **`list_sessions`** are GET requests that send all four common Managed Agents headers. The first returns the details of one session, and the second lists sessions.

A caller who wants an agent's report therefore passes a session ID to `list_outputs` and a file ID to `download`.